# Before and after: vendored dependencies in Code Review

A team using Code Review in Claude Code is tired of pull request comments on third-party code that it copies into `vendor/`.

## Before

The team's first attempt is a `REVIEW.md` (the file for review-only instructions) at `vendor/REVIEW.md`. It has no effect, because Code Review skips any `REVIEW.md` in or below a third-party directory name. Those names are `vendor`, `third_party`, `third-party`, `thirdparty`, `node_modules`, `bower_components`, `external`, `extern`, `deps`, `godeps`, `pods`, `carthage`, `site-packages` and `contrib`. Certain test, example and generated-code names are skipped in the same way.

Nesting and capitalization offer no way around this. Each name is compared with whole subdirectory names at any depth, without regard to case, so `ios/Pods/REVIEW.md` is skipped as well. Checks for such directories belong in the root `REVIEW.md` or in a parent subdirectory's `REVIEW.md` that Code Review reads.

## After

The instruction moves to the root file, where the team lists the paths and finding categories to skip:

```markdown
## Do not report

- Vendored dependencies under `vendor/`
- Any `*.lock` file
- Anything CI already enforces: linting, spellcheck

## Higher bar

In `scripts/`, only report if near-certain and severe.
```

Vendored dependencies, lockfiles, generated code and checks that CI already performs are the common entries for a skip list. The `scripts/` directory is treated differently because it warrants some review without full scrutiny. The team also protects its default branch, since some instructions need the root file on a protected default branch.